**We're estimating work to add a multiagent "orchestration mode" to our Claude API product. Is it a flag we flip or something we build?**

*My manager budgeted an afternoon, assuming it's one request field.*

You build it. Claude Platform has no API parameter for orchestration mode, the session-level switch that makes fanning work out to parallel subagents the default. Anthropic's example assembles it from three documented parts. Requests run at a documented effort value, `xhigh` in the example. Mid-conversation system messages announce that the mode is on, refresh it, and end it. The orchestration tool's description grants standing consent, meaning permission to run a workflow on substantive tasks without asking first while the mode is on. Check that your model and platform support mid-conversation system messages, because the reminders depend on them.